**A missing cache miss diagnosis doesn't mean no misses in Claude Code**

A status line script in Claude Code v2.1.260 or later can receive no diagnosis for a prompt cache miss even after misses have happened. One reason is that the session hasn't had a miss yet. The other is that the newest miss had no cause Claude Code could identify, and in that case the value returns to `null` even if an earlier miss was explained. The field that behaves this way is `prompt_cache.last_miss_cause`. To tell the two cases apart, look at `prompt_cache.last_miss_at`, which is `null` while the session has no misses.